The switch from `httpx` to `httpx2` in v1 of the Anthropic Python SDK affects code that hands `httpx` objects to the SDK or inspects the ones it gets back. Code that only passes plain values, such as `timeout=30.0` or `max_retries=3`, likely needs no change. One exception applies: tooling that hooks `httpx` itself, meaning tracing / APM instrumentation and HTTP mocking libraries. Such tools keep working but silently stop seeing the SDK's requests until they are pointed at `httpx2`.